The Learning Commons connector supplies state standards, underlying learning components and progressions, and high-quality curricula. It is included, at no cost, in a Claude for Teachers organization set up by a US K-12 school or district. The same organization also comes with the K-12 teaching plugin. Admins of the organization choose which connectors are enabled.